A graduate weighing a job in operations at a large investment firm wonders whether AI tools there reach ordinary business staff or stay with a few programmers. The firm she is researching is Millennium.

Anthropic's article of August 6, 2026 speaks to her question. It calls Millennium an early adopter of both Claude and Claude Code, and says the two were already used broadly across the firm at that date. The range it gives runs from trading desks and engineering to core business functions, so use was not confined to software teams. This existing adoption is the background to the project that the article announced: a digital risk analyst, co-developed by Millennium and Anthropic, that extends Millennium's use of Claude by helping risk managers with their analysis of risk positions.